Even the simplest call, listing all plugins, returns "not found" for a developer at a newly onboarded law firm. She has checked the path `GET /v1/organizations/plugins` three times for typos.

In the Plugins API for Claude Enterprise organizations, `404` has two meanings. The resource may not exist, or the API may not be enabled for the organization, in which case the endpoints read as nonexistent. A correct path with no ID in it points toward the second meaning.

Two more statuses belong in her error handler. A `409` signals that a name is taken, that a version's `content_scan` reads `processing`, or that a conflicting upload is in progress. A `413` signals that the request body is over the size limit, which is 200 MB for an upload and 32 MB for marketplace validation.